**Q: Hey all, we're weighing an upgrade from Claude Sonnet 4.5 to Claude Sonnet 4.6, and I'd love to read Anthropic's in-depth material on both first. Is that one doc or two, and where?**

You'll be reading two system cards, one per model. A system card is the detailed documentation that Anthropic publishes for a Claude model. The one for your current model, the Claude Sonnet 4.5 System Card, is at https://www.anthropic.com/claude-sonnet-4-5-system-card. The one for the model you're considering, the Claude Sonnet 4.6 System Card, is at https://www.anthropic.com/claude-sonnet-4-6-system-card. The addresses differ only in the last version digit, so check for `4-5` or `4-6` before you share a link. Both cards also appear on the Claude Platform "Model cards" page.